**Reading `session.status_idle` with `requires_action`**

`session.status_idle` with `requires_action` can show up while the client's own tool is still working. In a Claude Managed Agents (beta) session with async tools, where the agent continues during open calls, this happens when nothing else is running. The event's `event_ids` list contains the ID of the call's event:

```text
agent.custom_tool_use      E1, deploy
session.status_idle        requires_action, event_ids: [E1]
```

A later idle event can list `E1` again. The client runs each call once and ignores idle events for calls it has already started.